Claude Code on the web (now called cloud sessions) lets a developer kick off coding sessions without opening a terminal. The developer connects GitHub repositories and describes what is needed, and Claude handles the implementation. Anthropic's announcement of October 20, 2025 told users to visit claude.com/code to connect their first repository and start delegating tasks.